# The final integration test in Canopy's build plan

Canopy is a JIRA-like project management application specified in `prompts/canopy/BUILD_PLAN.md`, a file in the GitHub repository anthropics/riv2025-long-horizon-coding-agent-demo. That repository was built for the AWS re:Invent 2025 demo and is now archived: it is no longer maintained and its code is provided as-is for reference.

The plan includes a `final_integration_test` block containing 12 numbered end-to-end scenarios. Each one is a list of steps that mixes user actions ("Refresh page") with checks that begin with "Verify", and the steps use made-up sample projects and issues. The scenarios state what a finished Canopy must do; they are requirements, not test results.

Scenarios 3 to 12 address, in order, Kanban drag and drop, epic and child issue management, search and filtering, the sub-task workflow, board column customization, comments and the activity log, reports and dashboard, keyboard navigation, data export and import, and theme and preference persistence.

Refreshing the page is a recurring technique. In scenario 3, the tester confirms that the board has the columns To Do, In Progress, In Review and Done, creates an issue with the + in a column header, and drags it from To Do to In Progress. A refresh must then show that the status change was kept.

Scenario 12 applies the same method to user settings. Switching the theme from Light to Dark must update the UI immediately, and the dark theme must still be in place after a refresh. The default project must auto-load after a refresh, and a collapsed sidebar must keep its state. The tester also changes the date format preference and checks that dates on issues appear in the new format.